**What operations do the Claude Tag Bundle endpoints support?**

*Quick overview, please. Python.*

Five: list, get, update, attach and detach. A Bundle is a named set of access that Claude uses in Slack channels or workspaces, and these endpoints are part of the Claude Tag API beta for Claude Enterprise organizations only. In the Python SDK, the methods sit under `client.beta.organization.claude_tag.bundles`:

- `list()` lists your organization's Bundles.
- `retrieve()` reads one Bundle by its `capp_` ID.
- `update()` changes a Bundle, for example its `instructions`.
- `targets.create()` attaches it to a channel or workspace.
- `targets.delete()` detaches it.

Reads need the `read:claude_tag` scope and changes need `write:claude_tag`. Deleting a Bundle itself is possible only in claude.ai.